A setting row in the effective organization settings response of Anthropic's Compliance API has three fields: `name`, `type`, and `value`. The `type` tells you what shape `value` takes and is one of `boolean`, `integer`, `string_list`, `provisioning_mode`, or `data_retention`. This row, for example, has a nested object as its value:

```json
{
  "name": "data_retention_periods",
  "type": "data_retention",
  "value": {
    "chat": {"type": "fixed", "timescale": "day", "duration": 90}
  }
}
```

`content_redaction_enabled` is a `boolean` row, and `ip_allowlist_ip_ranges` is a `string_list` row.